**Q: Experienced operator here. When all our self-hosted Claude Managed Agents servers are saturated, do scheduled runs pile up and then fire in a burst?**

They don't pile up. While every server is busy, a scheduled run waits for up to 30 minutes so that messages from people go first, and then it starts. If the same schedule comes due several times during that wait, it runs only once. A frequent schedule can therefore produce fewer runs than its timing suggests during busy periods.

If busy servers delay your runs often, you have two remedies: add a server, or raise `scheduler.max_concurrent_turns`.